**Revising a skill that already exists**

Marta maintains a skill that her accounting team's Claude-based app uses to format monthly expense reports. The finance director has changed the report layout, and Marta has edited the skill's files on her laptop. She wants the revised files stored under the skill she already has.

The Claude API method for this is Create Skill Version, which is listed among the API's beta methods. It adds a new version to an existing skill and is called with a POST request:

```
POST /v1/skills/{skill_id}/versions
```

Marta replaces `{skill_id}` with the identifier of her expense-report skill and sends the files as form-data in the `files[]` parameter. All files must be in the same top-level directory, with a SKILL.md file at its root. The call returns a `BetaSkillVersion` object.